# Design Note: Reusing a Prompt with a Skill or a Project in Claude Enterprise

**Problem.** A team pastes the same long prompt into Claude every time it performs a recurring task. On Claude Enterprise this has a cost, because consumption is measured in tokens, the small chunks of text that Claude counts as it reads input and writes its response. Longer prompts tend to cost more, and so do longer conversations.

**Option A: a skill.** A skill is a customization that loads only when a task calls for it. Compared with re-sharing the prompt each time, it uses fewer tokens and produces more consistent results.

**Option B: a Project.** A Project holds instructions and files that persist for everyone it is shared with, which gives a similar kind of reuse. The difference lies in when the context appears. A Project's context is present in each conversation within the project, and it is not loaded on demand.

**Comparison.**

| | Skill | Project |
|---|---|---|
| What it saves | Re-sharing the prompt | Re-sharing instructions and files |
| When the context is present | Only when the task calls for it | In every project conversation |

**Recommendation.** Package the prompt as a skill if it applies to only some of the team's tasks, since it then loads just for those. Choose a Project when the instructions and files belong in every conversation that the people sharing it will hold there.